**Q: Need a script that checks both signature and provenance for all Claude Enterprise MCP tunnel artifacts before I deploy. Got one?**

Run this in bash or zsh with cosign 3 or later. Replace the placeholders with digests from the MCP tunnel releases page, not the registry.

```bash
(
  set -- \
    --certificate-identity-regexp '^https://github\.com/anthropics/(mcp-gateway|tunnel)/\.github/workflows/publish\.yml@refs/heads/main$' \
    --certificate-oidc-issuer https://token.actions.githubusercontent.com
  for REF in \
    us-docker.pkg.dev/anthropic-public-registry/charts/tunnel@<chart-digest> \
    us-docker.pkg.dev/anthropic-public-registry/images/tunnel-gateway@<gateway-digest> \
    us-docker.pkg.dev/anthropic-public-registry/images/tunnel-client@<client-digest>
  do
    cosign verify "$@" "$REF" > /dev/null &&
      cosign verify-attestation --type slsaprovenance1 "$@" "$REF" > /dev/null &&
      echo "Verified $REF" || exit 1
  done
)
```

Count the `Verified` lines. Three means you deploy by those digests, copying the release to your private registry if you use one. With fewer than three, don't deploy the release, and look up the fix under "Verification fails".